Planday is listed in the Claude marketplace on claude.com under the line "Manage Planday scheduling (Early access)". The integration links Claude directly to a user's Planday account. Once that connection exists, the user can manage scheduling, shifts and team absences through natural conversation with Claude. The listing marks the integration as early access.